**Connecting a server when the company holds its own keys**

Research engineer Beatriz wants Claude to run analyses on her team's Linux server. At her previous job, she linked such machines by running a Claude Code command in the server's terminal. Her new employer manages its own encryption keys for Claude, and she wonders whether the same route is open.

That route is remote control, and Claude Science can't use it in organizations with customer-managed encryption keys (CMEK). Auto-review isn't available in these organizations either, so she should plan her work without it.

SSH is the option for her server. In a CMEK organization, an Owner can let members run Claude Science code over SSH and on their own computers, unless the key covers only some workspaces. Beatriz must then send her messages from the Claude desktop app on her computer, not from the web or a phone.